Gabriel is a data engineer whose team uses Claude Platform on AWS. He needs a pipeline step that reports how large a prompt is without generating an answer, and he has AWS credentials and a workspace ID in environment variables.

The `count_tokens` endpoint on Claude Platform on AWS does this. It lives on the `aws-external-anthropic` host, and curl signs the request with AWS SigV4:

```bash
curl https://aws-external-anthropic.$AWS_REGION.api.aws/v1/messages/count_tokens \
    -H 'Content-Type: application/json' \
    -H 'anthropic-version: 2026-10-21' \
    --aws-sigv4 "aws:amz:$AWS_REGION:aws-external-anthropic" \
    --user "$AWS_ACCESS_KEY_ID:$AWS_SECRET_ACCESS_KEY" \
    -H "x-amz-security-token: $AWS_SESSION_TOKEN" \
    -H "anthropic-workspace-id: $ANTHROPIC_AWS_WORKSPACE_ID" \
    -d '{"messages": [{"content": "Hello, world", "role": "user"}], "model": "claude-opus-5-5"}'
```

The signing name in `--aws-sigv4` matches the host. The key pair goes in `--user`, the session token in `x-amz-security-token`, and the workspace ID in `anthropic-workspace-id`. Gabriel keeps `anthropic-version` at `2026-10-21` and uses the unprefixed model ID `claude-opus-5-5`.